**Q: We're an in-house team on default settings. Am I right that matter workspaces don't come into play when we run amendment-history?**

You're right. The amendment-history skill in Anthropic's claude-for-legal commercial-legal plugin checks `## Matter workspaces` in the practice-level CLAUDE.md. When `Enabled` is `✗`, the default for in-house users, the skill uses practice-level context. If workspaces are enabled and no matter is active, the skill tells Claude to ask which matter applies; you set one with this command or say `practice-level`:

```
/commercial-legal:matter-workspace switch <slug>
```

Claude is then told to load the active matter's `matter.md` for context and overrides, write outputs to `~/.claude/plugins/config/claude-for-legal/commercial-legal/matters/<matter-slug>/`, and never read another matter's files unless `Cross-matter context` is `on`.